# How to keep proof of BAA acceptance on Claude Platform on AWS

Accepting Anthropic's Business Associate Agreement (BAA) is part of enabling HIPAA readiness for an organization on Claude Platform on AWS. The acceptance happens in the Claude Console, and these steps make sure that a record ends up in the right hands.

1. **Find out which address was used at account setup.** Anthropic sends the record of acceptance to that address.
2. **Decide on a copy first.** One more address can receive the record, provided that it is entered before acceptance and shares the setup address's domain. With a setup address of `cloud-admin@example.com`, `legal@example.com` qualifies and `counsel@example.org` does not.
3. **Check the type of mailbox.** An account set up with a public email provider has no option to add a second address.
4. **Look through the workspaces for customer-managed encryption keys (CMEK).** A single workspace with such a key is enough that Anthropic might not email the record at all.
5. **Download the agreement if step 4 found a key.** After accepting, get the BAA from the **HIPAA compliance** card instead of waiting for an email.

Settle any doubts about scope before accepting, since the resulting configuration covers the entire organization and is permanent, even for an administrator. It is also specific to this organization and is not inherited from another Anthropic organization. The feature eligibility table and the list of what HIPAA readiness does not cover show its limits, and the HIPAA Implementation Guide sets out requirements, covered features and what to confirm with the account representative.